Eager to see numbers, the developer of a catering-quote generator wants to time a different Claude model this afternoon and decide afterwards what counts as a win. A measured latency search on the Claude API puts four things ahead of any such comparison.

First, the plan is agreed: levers in, levers out and why, the budget, the cost limit. Second, the baseline (the current setup) runs alone, twice side by side over the same tasks; the gap between the two runs is the noise. Third, five decision rules are written down, so none is chosen after seeing its result. They cover the wait and its percentile, the quality bar, the cost limit per task, what counts as a difference in seconds, and how ties are settled. Fourth, the plan is priced with the final re-run held back, since that fresh pass supplies the reported numbers.